Traffic flows in two directions while Claude works on a desktop through the Claude API: requested actions go out to the environment, and screenshots or command outputs come back. Some piece of software has to carry both and keep repeating the exchange, calling Claude, executing what it asked for, and reporting the outcome. For the computer use toolset, `computer_toolset_20260801`, that software is called the agent loop, and it forms the core of the whole integration.